Two tool names containing xray, one containing playwright and one referring to the current user appear on a Claude marketplace page for an end-to-end testing plugin. The xray pair is assign_xray_to_mabl_plan and assign_xray_to_mabl_test. The export tool is export_mabl_test_playwright, and the user tool is get_current_user. All four are part of the tool list of the mabl MCP server.